**Self-check exercises: Python code around a Claude batch moderation prompt**

Batch moderation places several user messages in one Claude API prompt and asks for a JSON list of those that violate a policy. Try each exercise before reading its answer.

**Exercise 1.** Given a list named `unsafe_categories`, format it for the prompt and say where it belongs.

*Answer.* Put one category on each line, then place the string inside `<categories>` tags. The prompt introduces it earlier with "Determine the messages to moderate, based on the unsafe categories outlined below."

```python
unsafe_category_str = "\n".join(unsafe_categories)
```

**Exercise 2.** List the three notes that end the prompt.

*Answer.* They read "Remember to analyze every message for a violation.", "Select any number of violations that reasonably apply." and "Do not include markdown formatting or code fences in your response."

**Exercise 3.** The variable `response` holds the result of `client.messages.create` in the Python SDK. Turn the reply into a Python object.

*Answer.* Select the first text block from `response.content`, then pass its text to `json.loads`.

```python
text_block = next(block for block in response.content if block.type == "text")
assessment = json.loads(text_block.text)
```

The text goes to the JSON parser unmodified, which fits with the note that forbids code fences.

**Exercise 4.** The submitted list is `user_comments` and the parsed reply is `response_obj`. Print the original wording of each flagged comment.

*Answer.* A violation's `id` matches the position of its message in the batch, so it works as a list index.

```python
for violation in response_obj["violations"]:
    print(user_comments[violation["id"]])
```